After a Zoom Contact Center integration has initialized context and identity, it has four named options for what to start next: scheduled callback, ZVA, video, or chat. The Zoom plugin for Claude, a partner-built plugin in anthropics/knowledge-work-plugins, groups these four under the term channel service in its Contact Center Integration guide.